If the short pause between holding `Space` and the start of recording in Claude Code voice dictation gets in the way, it can be avoided. That pause is the hold-mode warmup. Moving the dictation key to a modifier combination makes recording begin with the very first keypress, and `meta+k` is one example of such a binding. The other option is to leave hold mode for tap mode:

```
/voice tap
```